**Q: Did the choice of model influence Greptile picking Anthropic's agent framework, or were those separate decisions?**

They were linked. Greptile, the AI code review company, chose the Claude Agent SDK partly on a technical intuition that a model and its agent harness, the layer that orchestrates the model's work with tools, are tightly coupled. Co-founder and CEO Daksh Gupta also rated Anthropic's models highest. In Anthropic's case study he said: "It was clear to us that models and harnesses would be coupled, and the models were the best." He added, "That was a really big advantage for the Anthropic SDK." The ranking of the models is Gupta's own judgment.